**Keeping MCP tools working on a remote host while Claude Desktop is closed**

Closing Claude Desktop does not have to stop the MCP tools that a remote coding session uses. Since v2.7032.0, released on 2026-09-22, Claude Code on the remote machine runs the MCP servers configured in the desktop settings. If one is missing there, or the host has its own already, the session's MCP list says so. The change applied to Code tab SSH sessions that connect through the computer's own OpenSSH, called the new connection engine, which macOS and Linux use by default.